**An idle timer that counts only text can fire too early**

A client that resets its idle timeout only when visible text arrives may give up while Claude Opus 5.6 is still reasoning. Under `display: "summarized"`, this model holds each thinking summary until reasoning finishes, whereas Claude Opus 5.5 sent it along the way; the remaining response streams as before. The fix is to show users a progress indicator and treat any event as activity. That includes the roughly once-per-second signal the API emits during thinking, an empty `thinking_delta` event.